# How a Claude judge grades answers in the Claude Cookbook RAG guide

Retrieval augmented generation (RAG) lets Claude answer domain-specific questions from an internal knowledge base. The Claude Cookbook guide "Retrieval augmented generation", published July 2, 2024, builds such a system over the Claude documentation and tests it end to end on 100 questions. Each question has a reference, called the Correct Answer, and the pipeline's output, called the Generated Answer. A second Claude model acts as judge and compares the two. In the recorded run, Claude 3 Haiku generated the answers and Claude 3.5 Sonnet judged them.

The judge returns its reasoning and a true-or-false verdict, both wrapped in `<content>` tags:

```xml
<content>
<explanation>...</explanation>
<is_correct>true</is_correct>
</content>
```

Claude 3.5 Sonnet graded substance in that run. A Generated Answer could be phrased differently from the reference, or add detail of its own, and still be marked correct. Two conditions applied: nothing in it contradicted the Correct Answer, and no critical information was missing.

The second condition could fail an answer made entirely of accurate statements. One question concerned an advantage of prompting. The Correct Answer said that prompting adapts a model to a new domain when domain-specific context is supplied in the prompt, with no retraining. The Generated Answer described operational benefits such as resource efficiency and speed. Claude 3.5 Sonnet acknowledged that those statements were not wrong, yet returned `false`, because domain adaptation was the central point and the answer never reached it.

The guide warns that the evaluations can take a while and that a full run may hit rate limits, depending on usage tier.